**Executing a plan after plan mode in a headless Claude Agent SDK app**

A programmatic, headless application may need its agent to carry out a plan that was just written in plan mode, the mode in which nothing gets executed. The Claude Cookbook chief of staff agent notebook (September 12, 2025, Python, model `claude-opus-5-5`) described a gap here: the agent attempted to call `ExitPlanMode()`, a tool that matters only in interactive mode. For that case, it recommended sending a follow-up query so the agent acts with the plan in context, using `continue_conversation=True`.